The OnePay integration for Claude includes three credit score tools among the 20 tools on its Claude marketplace listing. The first is `get_credit_score`, the second is `get_credit_score_factors`, and the third is `get_credit_score_history`. All three names begin with `get_credit_score`, which distinguishes them from the credit card tools in the same list, `get_credit_card_summary` and `get_credit_card_transactions`.